**Our bootstrap server sends the GCP project ID to Claude Desktop on 3P, but it doesn't apply until users approve it. Why, and can we avoid that?**

`inferenceVertexProjectId`, the string key holding the Google Cloud project ID for Vertex AI inference (available since Claude Desktop 1.2581.0), is marked as requiring consent. When a bootstrap server delivers its value, the value takes effect only once the user approves it. The exception is when machine-scoped device management set that server's address, and the `trustBootstrapDelivery` key overrides this default behavior.

You can also skip approval by delivering the project ID another way. A value set in an MDM profile, in the local configuration file or in the Enterprise Admin Console applies with no user approval.